`subsession-broadcast-message` and `subsession-state-change` are two subsession events in the Zoom Video SDK for Web. The first fires when a broadcast message is received, and its payload holds a `message` string. The second fires when the subsession state changes, and its payload holds `status`, of type `SubsessionStatus`. The Zoom plugin for Claude documents both:

```typescript
client.on('subsession-broadcast-message', (payload: {
  message: string;
}) => {});

client.on('subsession-state-change', (payload: {
  status: SubsessionStatus;
}) => {});
```